# Worked example: a Stop hook that keeps Claude working until tests pass

Hooks in Claude Code are user-defined shell commands, HTTP endpoints or LLM prompts that execute automatically at specific points in the tool's lifecycle. They can also launch tasks for subagents, which are separate Claude instances with their own context windows, without anyone invoking them by hand. Anthropic's April 7, 2026 subagents guide illustrates hooks with a Stop hook backed by a script at `.claude/hooks/check-tests.sh`.

The sequence runs as follows:

1. Claude finishes its turn, and the Stop event fires.
2. A `stop_hook_active` guard at the top of the script checks whether Claude is already continuing because of an earlier stop-hook block. If so, the script lets Claude exit, which prevents an infinite loop.
3. Otherwise the script runs the test suite.
4. When tests fail, it returns JSON containing `decision: "block"` and a `reason`.
5. Claude Code reads that response, refuses to let Claude stop, and passes the reason back into the conversation as an instruction to keep working.

This hook resembles the CI-like local quality gate that the guide lists among good uses of hooks. The other two listed uses are automatic review of every commit before it is created and security checks that run without anyone remembering to request them.

The guide attaches a caution about timing. It describes hooks as the most automated approach to subagent orchestration and says conversational invocation or CLAUDE.md instructions make a better starting point. Hooks are meant to come later, once workflows have matured and it is clear which requests keep recurring.